**The Stop control for personal connector tasks in Claude Tag**

Stop ends a Claude Tag task that is using your personal connectors, meaning the tools such as a calendar, inbox, or issue tracker that you set up in your own Claude account. You will find it under the message in which Claude says it is going to use your connectors. Select Stop there to halt the task.